A tier mistakenly left out of a Claude model × effort cost search by the initial cost-plausibility screen has exactly one route back in. The search must see the grid's top tier miss the eval's quality floor at low effort, then pass only in cells priced close to the tier sitting above the grid. At that point the higher tier's low-effort cell gets a probe before the search ends, with its cost estimated from a token profile measured at matching effort. The mechanism is the extension trigger, and no other rule moves the walk upward.